Once the charts for an equity research report are generated, Anthropic's initiating-coverage skill has Claude record all of them in a single text file. In the sample code, entries pair a file name with a description, such as "chart_02_revenue_growth_trajectory.png - Revenue Growth Trajectory". This file is the chart index, and creating it is Step 5 of Task 4 in the equity-research plugin of anthropics/financial-services.